**"More than one Claude organization is connected to this GitHub account"**

This comment from Claude can appear on a GitHub pull request that has no **Claude Approvals** check, the check that reports who still has to approve. Ask an Owner or Claude Ship admin of the Claude organization that should run Approvals to open **Organization settings > Claude Ship** (claude.ai/admin-settings/claude-ship) and click **Connect** next to the repository's GitHub organization. After that is done, push a commit to the pull request.